**Which repository's settings win on a default Claude Code self-hosted runner?**

*New to this. Our runner uses default flags and my session includes two repos. Whose `.claude/settings.json` and `.mcp.json` get used?*

The first repository's. With `--capacity 1`, which is the default, and the runner's built-in checkout, a multi-repository session in a Claude Code self-hosted environment (public beta on Team and Enterprise plans) starts in the first repository in its list. That repository's `.claude/settings.json` takes effect as project settings and its `.mcp.json` loads. The second repository's files don't.

Two conditions change this. In a project thread, no repository's project settings or `.mcp.json` load. With a `--capacity` above one or a `checkout` hook, the session starts in a per-session directory, and again neither file loads from any repository.